# Decision guide: reading `is added but ignored` in Claude Code

Claude Code records the plugin marketplaces you have added in `~/.claude/plugins/known_marketplaces.json` and checks the entries every time it reads that file. An entry that fails produces `Marketplace "<name>" is added but ignored`, and neither the marketplace nor its installed plugins load. You can see the report with `claude plugin list` in the shell, which gives a reason and fix for each affected plugin, or on the **Errors** tab of `/plugin` in a session, where the fix sits on the line below the reason.

The text after `is added but ignored` tells you which check failed:

| Text | Meaning |
| --- | --- |
| `Its location is on a network drive, has "." or ".." in its path, or couldn't be checked`, or the same about `The folder or file it was added from` | The marketplace's directory or its original local path is on a network location, contains a `.` or `..` segment, or couldn't be checked |
| `Its git URL can't be used: <reason>` or `Its URL can't be read as an https:// or http:// address` | Claude Code refuses to clone or fetch from the recorded URL |
| `Its source doesn't match its extraKnownMarketplaces entry in user or managed settings` | The entry differs from the settings declaration of the same name |
| `(see the debug log)` | The name itself is refused, such as another spelling of a name reserved for Anthropic |

For a location problem, re-add from a copy on this computer, or trust a network folder through `extraKnownMarketplaces` in user or managed settings. For a mismatch, re-add from the declared source or change the declaration. For a refused name, find the entry in the debug log and remove it, using the `Remove it:` command when given; the same name will be refused again.